On his own workstation, Tomás is trying out company sign-in for Claude Code with Docker Compose and no ingress in front. The sign-in link he gets back points to a production hostname that doesn't exist yet.

He is testing Claude apps gateway, the self-hosted sign-in and routing service for Claude Code, and its browser links come from `public_url`. Verifying a local Compose setup takes three changes:

1. Set `public_url: http://localhost:8080` in `gateway.yaml` and restart the gateway.
2. Add `http://localhost:8080/oauth/callback` as a second redirect URI on the identity provider's OAuth client.
3. Use `http://localhost:8080` in the discovery and device-authorization checks.

```bash
curl -s http://localhost:8080/.well-known/oauth-authorization-server | jq
curl -s -X POST http://localhost:8080/oauth/device_authorization | jq
```

Tomás then opens the returned `verification_uri_complete` to test the browser step. At `/login`, Claude Code accepts plain `http://` only for a loopback host: `localhost`, `127.0.0.1`, or `::1`.